An equity research director has watched an AI agent produce a polished demo, but he has no idea how it would handle the tasks his analysts actually do each week. Anthropic's guide "The AI investment firm" describes how leading firms settle this, under the practice "test agents on the team's work." For each core process, the team builds a test set from its own real work. It then scores the agent against one of two references: a human baseline or a desired output. These scored tests are called evals. The director would gather real tasks from one core process, choose either his analysts' recorded performance or the output he wants as the standard, and score the agent against it. Each other core process would get a test set of its own.